The draft-then-verify pattern has Claude write from supplied documents only and then audit its own text. In a prompt for a product press release, the checking instruction follows the documents:

```text
After drafting, review each claim in your press release. For each claim, find a direct quote from the documents that supports it. If you can't find a supporting quote for a claim, remove that claim from the press release and mark where it was removed with empty [] brackets.
```

Claims lacking a direct quote are dropped, and the brackets record each deletion. The pattern reduces hallucinations (incorrect or context-inconsistent text), though not completely.